**From a laptop demo to a real deployment**

An engineer has a log-analysis agent working on her laptop. She followed the self-hosted sandboxes quickstart for Claude Managed Agents (beta), and now her operations lead asks how it should run in production.

What she has today is one particular setup. The quickstart runs a single `ant` CLI worker, the process that claims sessions from the queue. That worker polls continuously and runs every session in one process.

Production deployment comes down to two choices. The first is how the worker claims work: always-on means a long-running process keeps polling, while webhook-triggered means a handler starts polling when an event arrives. The second is where each session runs: in process, inside the worker that claimed it, or in a fresh sandbox per session.

Her laptop demo is therefore always-on and in process. She can tell her lead which of those two answers to keep and which to change.